An email with the subject line "Secure link to log in to Claude.ai" carries a link for logging in to a Claude account. It arrives after a person types their email address on the Claude login screen, in a browser, the desktop app or a mobile app, and clicks "Continue with email." This route suits people who prefer logging in with an email address over using Google credentials.